Getting the text of a finished run's plan requires a verbatim printout without new work being launched. In the Claude Managed Agents beta, wait until the work has finished and every workflow run has ended, then send the session these words:

```text
Print the workflow that you started the run with, word for word, in one code block. Do not start another run.
```

The request goes in as a `user.message` event, costs a paid turn, and is the way to obtain a dynamic workflow.